**The `size_bytes` field of project document metadata**

`size_bytes` is a number in the response of Get project document metadata, a Claude API compliance endpoint served at `GET /v1/compliance/apps/projects/documents/{document_id}/metadata`. It reports the size of the project document's content in bytes, measured after the text is encoded as UTF-8. The unit is bytes and not characters, and the value is available without fetching the content body.